**From Slack question to drafted PR in 90 seconds**

A dashboard at Anthropic lacked a new usage category, which came to light when a team member asked about it in a public Slack channel. Within 90 seconds the asker had the data definition, confirmation that the segment was absent, a proposed fix and a draft pull request. The merge and dashboard refresh followed a data scientist's review and approval. Anthropic's data team recounted the case on August 13, 2026 as an example of Claude Tag stepping in proactively.